**Q: We've used company lookups elsewhere for years, and I assumed that with S&P Global data you type a company name and it always finds the right entity. Why does the funding-digest skill have a whole set of rules about names?**

The assumption holds for most companies but not all. According to the funding-digest skill in the S&P Global plugin (in Anthropic's anthropics/financial-services repository), S&P Global's identifier system resolves company names to legal entities. That works well in most cases, yet it has known failure modes, and they show up as empty results. The skill therefore sets out entity-resolution rules, which cover getting a name matched to the right record, and says to apply them throughout the workflow "to avoid silent data loss."